**How to make an `anthropic_beta_memory` update conditional**

A memory is a text document at a path inside a memory store, and the Anthropic Terraform provider (public beta) manages one through the `anthropic_beta_memory` resource. An update is unconditional when the optional `precondition` attribute is omitted. These steps make an update apply only while the stored content matches what you expect.

1. **Get the hash of the content you expect.** Every memory has a read-only `content_sha256`, the SHA-256 digest of its UTF-8 content bytes, written as 64 lowercase hexadecimal characters. A prior read or list call is the typical place to get it. A response that uses `view=basic` is enough: it returns `content` as `null`, but `content_sha256` and `content_size_bytes` are set regardless of `view`.

2. **Or compute the hash yourself.** The server applies no normalization to the content, so a client that hashes the same UTF-8 bytes locally arrives at the same digest.

3. **Fill in the nested attributes.** The name `content_sha256` appears at two levels. `precondition` requires a nested attribute called `content_sha256`, and inside `precondition.content_sha256` is an optional string, also called `content_sha256`, which holds the expected hash of the stored memory.

4. **Apply, and watch for a 409.** The precondition is the condition that the memory must meet for the update to apply. If the condition fails, the request fails with HTTP status 409.

To go back to unconditional updates, remove `precondition` from the resource.